During code review for a podcast show-notes generator, a teammate proposes a fix for long pauses: switch to the Python SDK's async client and make the episode-transcription function asynchronous, so that Claude writes the summary while audio is processed.

The change is valid Python SDK usage. With the async client, a tool for the beta tool runner uses `@beta_async_tool` in place of `@beta_tool` and is defined with `async def`. It won't produce the hoped-for overlap, because two separate things share the word "async." An async function is a property of your own code. Async tools is a Messages API feature that lets Claude keep working while a slow tool runs, and it has no connection to how a function is declared.

The tool runner lacks support for async tools, so Claude still waits for the transcription result. Using that feature means writing the loop yourself.